**Q: Can I make the Claude API fail loudly when an image is too large? It shrinks them without telling me, and then my coordinates drift.**

Yes. Add this field to the image block in your request:

```json
"transformations": {"oversized_image": "error"}
```

With that setting, an image that would have been resized is refused with a 400 response, and the error names the size that fits. Resize to those dimensions and send it again.

This suits code that depends on pixel coordinates, because Claude reports positions in the image it processes. When nothing can be downscaled behind your back, an accepted image is one whose pixels match the coordinates you get.